"Results in under five minutes" is the promise a marketer wants on the landing page of a hobby-electronics research agent. The developer looks for a minutes figure in Anthropic's measurements of the elapsed-time clock, a marker like `[elapsed 252s]` paired with a time-matters sentence, and finds only ratios between configurations.

Anthropic reports it that way on purpose. Its Claude Opus 5.5 agents used search and fetch tools hosted by an evaluation harness, plus Python and a shell in a sandbox. Those tools set part of the time, and the developer's own tools will run at a different speed.

One more caveat applies to DRACO, the deep-research benchmark. An Anthropic-internal safety check that customer requests don't have added time to every request, and the agents without the changes made more requests. The DRACO time savings therefore probably look slightly larger than they are.